**Floor plan formats for the floor view**

The floor-view setup of the Claude for Manufacturing `daily-production-report` skill takes a floor plan as a PDF or an image. A DWG or any other CAD file cannot be read directly, and the skill instructs Claude to say so and request a PDF or image export. Each drawing should cover one floor. When a plan shows several floors or a mezzanine, Claude is told to point this out, ask for one floor at a time and set up the main floor first, because other floors are not supported yet.